An events-planning agent gains a seating-chart tool partway through a job and later loses its venue-search tool. Then the early part of the conversation gets summarized. The developer, Amara, starts writing her own ledger of which tools were switched on and off in the summarized stretch.

The Claude beta Messages API already records this. A `compaction` block, the block that holds a summary of previous context, has an optional `tool_changes` array. It contains the `tool_addition` and `tool_removal` entries that take the request's `tools` to the tool set in effect at the end of the compacted range. The server returns the array on the block, and the caller sends it back unchanged with that block in later requests.

Amara drops the ledger. Her code keeps the whole `compaction` block, including `tool_changes`, without reordering, editing or pruning the entries. The field can also be null.